A Claude API response can carry an undocumented property, and a Java application can still read it. The Anthropic Java SDK collects such properties in a map from `String` names to `JsonValue` objects, its representation of raw JSON. You obtain that map by calling `_additionalProperties()` on the response, then look the entry up with `get`. This chain sends a Messages request through `client` with `params` and pulls out a property named `secretProperty`:

```java
import com.anthropic.core.JsonValue;

JsonValue value = client.messages().create(params)
    ._additionalProperties()
    .get("secretProperty");
```